Fever Event Discovery, a plugin in the Claude marketplace, searches for live entertainment events in four ways, according to its listing: by city, by date, by location, or by keyword. The listing says these searches run across concerts, shows, festivals, immersive experiences, and more, so the four named event types are not the full range covered.